Goldman Sachs, Mercedes-Benz, and the US Army are among the enterprises where one of the first AI software engineers has been deployed. That product is Devin, which came out in early 2024. Anthropic's customer profile says the early move into AI software engineering drove explosive demand for it. The company behind Devin is Cognition, a North American startup in the software industry that uses the Claude Platform.